**Q: Once I define a calculator tool, Claude runs the calculation on its side, right? And can I ship the cookbook's calculator function as is?**

No on both counts. In the Claude Cookbook recipe "Using a calculator tool with Claude" (April 3, 2024; Python SDK, model set to `claude-opus-4-1`), Claude only requested the call. The developer's own code executed it:

```python
def process_tool_call(tool_name, tool_input):
    if tool_name == "calculator":
        return calculate(tool_input["expression"])
```

For `15910385 / 193053`, the developer-written `calculate` function returned the string `82.41459599177428`. That function strips disallowed characters and then evaluates the expression:

```python
expression = re.sub(r"[^0-9+\-*/().]", "", expression)
result = eval(expression)
```

The recipe calls `eval()` bad practice and uses it for demonstration only. For production, it recommends a safer alternative such as `ast.literal_eval` or a math parser.